# Coming back out of a text box, group, or artboard in a Claude deck or design

After typing in a text box in Claude Slides or Claude Design, you end the edit with Escape, and that key then brings you out to the slide or out of the artboard. Sometimes you want to climb just a single level, for example from an object up to the group that holds it. The shortcut for rising level by level is Shift+Return (Shift+Enter on Windows).